During a test of a Mac app for virtual fitness classes, an instructor swaps headsets and another participant drops off the network and returns. The lead developer, Rafael, wants his app's picture of who is present and what is streaming to stay correct through such moments.

The partner-built Zoom plugin for Claude includes a Video SDK macOS runbook whose fourth check covers event and state handling. It gives three rules. Participant state should be keyed by user/session IDs. Subscribe and unsubscribe transitions should be reconciled for video, audio and share streams. Reconnect and device-change events should be treated as first-class state transitions.

In Rafael's app, the headset swap is a device-change event and the returning participant involves a reconnect, so his state handling should model both explicitly and look participants up by ID.